**Q: Which agents ship with the Arfiti plugin for Claude, and what does each do?**

The Claude marketplace listing shows three. balance-sheet-analyzer takes a balance sheet or trial balance document, extracts structured account lines, maps them to the entity's chart of accounts and detects what additional data is needed. payroll-specialist researches a country's payroll taxes and contributions from official sources, including their brackets and ceilings, the authorities an employer pays, and statutory per-diem and mileage limits. tax-researcher, also working from official sources, covers a country's indirect taxes (VAT/GST/sales tax), tax authorities and jurisdictions, filing forms and calendars, and withholding tax on payments.